Ravi generates his dotfiles with a configuration tool, and `~/.claude/settings.json` on his machine is a link to a file that the tool produces. After he runs `/model` in Claude Code and picks a model, the notice says "couldn't save it as your default" and ends with `can't be written (EROFS)`.

In this notice, `can't be written (<code>)` carries the operating system's error code in the parentheses. `EROFS` appears when the user settings file, or the file it links to, sits on a filesystem that refuses writes. The current session does run on the model he picked, but new sessions still start on the old default.

The general fix is to make the file writable and switch models again. Because another tool generates Ravi's file, he should set the `model` key in that tool instead.